Some intake forms should produce no quote at all. An estimator may have turned the inquiry down (`bid_decision_state` is `declined`), in which case reopening calls for a fresh decision. A newer revision may have replaced it (`inquiry_state` is `superseded`), so the newer one gets quoted. Or the form may lack `field_sources`, the map from each field to where it came from, leaving the estimator nothing to verify against. In the claude-for-manufacturing plugin, the intake form contract makes each of these a block on the whole inquiry for the `quote-build` skill.